A hospital-supply analyst named Dele asks Claude to compare delivery times across regions. Claude answers with a proposed outline, and one step groups the data by month when Dele needs it by week. His first instinct is to close the chat and retype the whole request.

Starting over is unnecessary in Claude Science, where Claude writes and runs code in a chat to analyze data. The outline is a plan, which Claude may show before long work or when a decision is the user's. Dele has three ways to respond to it:

- Approve the plan, which lets Claude start.
- Tell Claude what to change, for example "group by week, not by month."
- Edit the plan himself.

For one wrong step, either of the last two options fixes the problem within the same conversation.